Fourteen hours per week was the average time that in-house legal teams said they saved with a Claude-powered legal platform. The number is self-reported, coming from a structured survey that covered more than 100 active customers. The platform in question is GC AI, which in-house lawyers use for legal research, contract review, and drafting, and Anthropic cites the result in its GC AI case study.